**Planned workflows without asking every time**

Wei has a day of heavy migration tasks ahead on an e-commerce backend. For each one he has been typing a request that Claude organize the job as a workflow, and he would prefer to state that preference once for the whole sitting.

Ultracode is the Claude Code setting for this. It has Claude plan a dynamic workflow for each substantive task in the session. Wei turns it on with a command:

```text
/effort ultracode
```

The cost is that requests use more tokens while it's on. If he had only one large job, he could keep asking for a workflow in his prompt instead. Dynamic workflows also have a prerequisite, a verification loop, so Wei should give Claude a check it can run, such as the test suite or a build.